**Q:** Checking my memory of the React `VideoGrid` example in the Zoom plugin for Claude: it lowers the resolution once a fifth camera comes on, yes?

**A:** Yes. The `VideoGrid` example in the plugin's video-rendering guide for the Zoom Video SDK for Web renders tiles at `VideoQuality.Video_360P` when four or fewer participants have video on, and at `VideoQuality.Video_180P` when there are more. The count comes from the component's `participants` list, which holds only users whose video is on. The chosen value is passed to every `VideoTile`, the component that displays one user's video, through its `quality` prop.

```typescript
const quality = participants.length <= 4
  ? VideoQuality.Video_360P
  : VideoQuality.Video_180P;
```